**Agentic loop (Claude Code)**

The agentic loop is the cycle Claude works through for every task in Claude Code. It gathers context, takes action, verifies the results, and repeats until the task is done. Each tool use returns information, and that information informs the next step. You can interrupt the loop at any point to redirect Claude.